**Comparison: Compliance API keys with and without enrollment in Claude's centralized management**

Claude's centralized management places a parent organization above a company's Claude Enterprise and eligible Claude Platform organizations, where it manages their domains, single sign-on, directory sync (SCIM) and related security settings. A company gets this parent by enrolling, a step that can't be undone. When the feature became generally available, the rules for Compliance API keys that work across every organization changed, and one of the changes applies whether or not a company enrolls.

| Question | Company has not enrolled | Company enrolled with a Claude Enterprise organization |
|---|---|---|
| Can an admin of an individual organization create a key that works across every organization? | No, this is no longer possible. | No, this is no longer possible. |
| Is there a parent organization owner who can create such a key? | No, because the parent organization comes with enrollment. | Yes, a parent organization owner can create one. |

An enrolled company with a Claude Enterprise organization has one more restriction to note: admins of its individual organizations can't turn a disabled key back on.

The reach of a key made at the parent is wide. It can read data in every organization under that parent, and if it carries the delete scope, it can delete that data as well. Reading comes with any Compliance API key created at the parent, while deletion depends on the scope.